Over 325 seconds for a single tool call is one of two signs that a Claude Managed Agents client needs sturdier handling. The other sign is a call that may pause until someone approves it. If either applies, and real users rely on the client, TypeScript developers on the beta sessions API should skip the basic `for await` streaming example, which doesn't handle dropped streams or restarts. The code to build on is the reference custom tool loop, available with SDK version 1.19.0 onward.